**Worked example: one fallback list, streamed from PHP and from Java**

A team uses the same two-entry list with the beta client-side refusal fallback middleware in two Claude SDKs: `RefusalFallbackMiddleware` in PHP and `BetaRefusalFallbackInterceptor` in Java. The first entry is:

```json
{"model": "claude-opus-5", "thinking": {"type": "adaptive"}}
```

All calls stream through the beta namespace. A credit token is the token that a refusal can carry into the retry.

*Case 1: a refusal with a token.* Both retry, as all seven SDKs with the middleware do. PHP applies `model` and `thinking`, since PHP, Python, and Go honor every entry field. Java applies `model` and skips the entry's `thinking`, because Java, TypeScript, C#, and Ruby take only `model` and `speed` when streaming.

*Case 2: no token and no output yet.* PHP retries, like Python and Go. Java hands the refusal to the caller, like TypeScript, C#, and Ruby.

*Case 3: no token, with text already streamed.* Neither retries. No SDK does in this case.

*Case 4: the first entry's request fails.* The middleware skips it and gives the token to the second entry. If that one fails as well, the caller gets the refusal.

*The next PHP turn.* The middleware strips the `fallback` block that marked the handover. From that turn it also removes unanswered `tool_use` blocks, on streaming requests only. The PHP code must leave out the remaining pre-fallback blocks, such as thinking blocks and `connector_text`.

PHP's clients for Amazon Bedrock (`bedrock-mantle`) and Microsoft Foundry lack the beta namespace, so the retry there has to be written by hand.